When a user asks Claude to look up a nonprofit in Candid's data, the search query serves a single purpose, which is retrieving relevant results. Candid receives no personal user data, and the nonprofit information being accessed is limited to what is publicly available. These are the data practices of the Candid connector, a beta integration that users on paid Claude plans can enable.